**Picking a scope for a key that lists users' Claude Code sessions**

*New to this. I'm about to ask our organization owner for a key so that I can see the sessions people run in Claude Code and read what happened in them. What do I ask for?*

Ask for a Compliance Access Key with the `read:compliance_user_data` scope. This key type belongs to Anthropic's Compliance API, and primary owners or organization owners create it on the API settings page in claude.ai.

With that scope, the key lists the sessions your organization's users run in Claude apps and agents, such as Cowork and Claude Code, and retrieves their transcripts. The same scope retrieves claude.ai chats, files, and projects. One limit applies for Claude Enterprise organizations: local session transcript content isn't captured while the Compliance API is off.